One agent in Claude Managed Agents (beta) does not have to choose between expertise that Anthropic built and expertise that a team uploaded. A single list can hold both, and each entry declares `anthropic` or `custom` as its `type`:

```python
import anthropic

client = anthropic.Anthropic()
agent = client.beta.agents.create(
    name="Financial Analyst",
    model="claude-opus-5-6",
    system="You are a financial analysis agent.",
    skills=[
        {"type": "anthropic", "skill_id": "xlsx"},
        {"type": "custom", "skill_id": "skill_01AbCdEfGhIjKlMnOpQrStUv", "version": "latest"},
    ],
)
```

In the Python SDK, that list is passed as `skills` to `client.beta.agents.create`, here for an agent on `claude-opus-5-6`.